Never added, revoked, or expired: each of these states leaves a certificate authority (CA) inactive on a Claude Enterprise MCP tunnel, and the remedy depends on which one applies. An Owner adds your own CA to the tunnel if that step was missed. In the other two states, you replace the tunnel's CA. To test for this cause, print the CA fingerprint and look for it under **Certificates** on the tunnel's page. The symptom that prompts the test is `tls handshake failed` repeating per request in the proxy log.